**Reference table: match settings for a GitHub Actions federation rule**

In Workload Identity Federation (WIF), a federation rule's `match` block compares claims in GitHub's OIDC token with values that you set. Only workflow runs that match can obtain an Anthropic access token for the Claude API. The `subject_prefix` field tests the `sub` claim, and `claims` tests other named claims.

| Setting | Where it goes | What it does |
|---|---|---|
| `"repo:your-org/your-repo:*"` | `subject_prefix` | Limits the rule to one repository and excludes the organization's others |
| `"ref": "refs/heads/main"` | `claims` | Admits the protected branch and excludes feature branches and pull-request runs |
| `"repository_owner": "your-org"` | `claims` | States the owner outright, as defense in depth against edge cases in parsing `sub` |
| `"repo:your-org/your-repo:environment:production"` | `subject_prefix` | Limits a deploy job's rule to one deployment environment |

Two rows need a comment. The branch value can be your release branch in place of `main`. The environment setting should be paired with required reviewers on that environment in GitHub.

One value is absent from the table because it is unsafe when used alone: `repo:your-org/*`. It matches every repository the organization has. Lacking a `ref` constraint, it also accepts `pull_request` runs that come from forks, which means any person able to open a pull request against a matching repository could end up holding a federated Anthropic token.

The settings combine. A rule for runs on `main` in a single repository can use three of them together:

```json
"match": {
  "subject_prefix": "repo:your-org/your-repo:*",
  "audience": "https://api.anthropic.com",
  "claims": {
    "ref": "refs/heads/main",
    "repository_owner": "your-org"
  }
}
```

Choose the narrowest combination that still covers the workload.